Late on a Sunday, a graduate student in marine biology named Leila has just installed a plugin so she can text Claude Code from her Mac's messaging app. Now she wants to know what stands between installation and the first conversation.

For the iMessage plugin for Claude Code, there are three steps after installing. First, Leila opens macOS System Settings and grants her terminal Full Disk Access. Second, she runs the plugin's guided setup command:

```
/imessage:configure
```

Third, once the plugin is configured, she sends herself an iMessage, and that starts her chat with Claude through Messages.app. The plugin reads her local `chat.db` directly and sends replies through AppleScript. If she later wants a labmate to reach the assistant too, she can manage that with `/imessage:access`.